**Writing a test fixture for browser file uploads. Need a realistic call from Claude, please.**

With `file_upload` enabled on the browser use tool (`browser_toolset_20260801`; the member is off by default), the Messages API delivers a `tool_use` block like this:

```json
{
  "type": "tool_use",
  "id": "toolu_01N7gVzFEfZjLjgsYwnrPgrF",
  "name": "file_upload",
  "toolset_name": "browser",
  "input": {
    "target": { "type": "ref", "ref": "ref_12" },
    "paths": ["/home/user/uploads/summary.pdf"],
    "tab_id": "tab-2"
  }
}
```

Keep `target` as an element reference in every fixture. A reference such as `ref_12` is a tag that `read_page` or `find` attaches to an element. Coordinates aren't accepted for this member, because setting files on an input requires the element's identity. The `tab_id` field is optional.